Set Plugin Installation Setting is a beta Claude API endpoint that uses the `POST` method. It sets an installation setting on an organization-owned Plugin, or changes one, and the setting applies either to the whole organization or to one RBAC Group. Installation settings say which members a Plugin is for. The path carries two parameters, `{plugin_id}` and `{target}`:

```
POST /v1/organizations/plugins/{plugin_id}/installation_settings/{target}
```